**How to let Claude Haiku 5.5 decide when to search, using the Anthropic Python SDK**

These steps follow the Claude Cookbook "Tool choice" notebook (published May 15, 2024), whose search tool is a mock that performs no real web search.

First, define the tool as a dictionary with three keys: `name`, `description` and `input_schema`. The schema has `"type": "object"`, describes each argument under `properties`, and lists mandatory arguments under `required`.

Second, write a system prompt that tells Claude when searching is warranted: answer from existing knowledge where possible, search only when no confident answer is available, and search when the question seems to concern a future event. Insert today's date into the prompt as well.

Third, call `client.messages.create` with the tool in `tools` and, alongside it, `tool_choice`, the parameter that specifies how Claude should call tools. The value `{"type": "auto"}` leaves the decision to Claude.

```python
from datetime import date
from anthropic import Anthropic

client = Anthropic()

web_search_tool = {
    "name": "web_search",
    "description": "A tool to retrieve up to date information on a given topic by searching the web",
    "input_schema": {
        "type": "object",
        "properties": {
            "topic": {"type": "string", "description": "The topic to search the web for"},
        },
        "required": ["topic"],
    },
}

system_prompt = f"""
Answer as many questions as you can using your existing knowledge.
Only search the web for queries that you can not confidently answer.
Today's date is {date.today().strftime("%B %d %Y")}
If you think a user's question involves something in the future that hasn't happened yet, use the search tool.
"""

messages = [{"role": "user", "content": "What color is the sky?"}]

response = client.messages.create(
    system=system_prompt,
    model="claude-haiku-5-5",
    messages=messages,
    max_tokens=2048,
    tool_choice={"type": "auto"},
    tools=[web_search_tool],
)
```

Finally, check the type of the last content block, `response.content[-1]`. A type of `"text"` means that Claude answered without a tool, and `"tool_use"` means that Claude wants to use one.